A Mac fleet manager rolls out Claude Desktop as a third-party (3P) deployment whose bootstrap server delivers a credential helper. Employees message her asking why the app wants their consent.

This prompt arrived in Claude Desktop v1.25927.0 (2026-08-04), which began asking each user once when the bootstrap configuration includes settings that run local commands, such as credential helpers and local connectors. The release added `trustBootstrapLocalExec`: setting it to `true` accepts those settings for everyone in advance. It defaults to `false` and is accepted only from MDM (device management) or a local configuration file, so she puts it in her MDM profile rather than on the bootstrap server.

Version v1.26832.0 (2026-08-06) renamed the key `trustBootstrapDelivery`, because it then covered sign-in targets as well. The previous name continued to work in existing profiles.